Ingrid supervises operations at a regional bike-rental company. A staff member proposes building automations by describing them to Claude, and Ingrid hesitates. If something is assembled in a conversation, she asks, will anyone be able to see how it works afterward, or adjust it when the rental process changes?

The listing for the Make plugin in the Claude marketplace speaks to this directly: "Everything stays visible in Make's visual landscape, so you can inspect and change it anytime." By the listing's account, automations and AI Agents built from Claude are not hidden away in the chat. They remain on view in Make. So Ingrid, or anyone maintaining them later, can look over what was built from Claude in Make's visual landscape and edit it whenever needed.